**Computing the value that matches a key to a checkpoint signature line**

Hash the DER `SubjectPublicKeyInfo` with SHA-256 and keep 4 bytes from the front: the result links a public key to a signature line on a checkpoint of the Compliance API's beta Access Transparency transparency log. No name enters the calculation, unlike the Ed25519 key ID of the base signed-note format, so the result is unaffected by the origin (the log's name). This is the ECDSA note-verifier rule. The full digest is `fingerprint`, and the 4-byte prefix, which selects a key without identifying it, is `key_hash`.